A microbiologist's habit is to ask an AI for a complete document in one go, dislike the result, and start over. He wants a method that keeps his own thinking in the text.

The writing lesson in AI Fluency for Scientists (beta), a Claude Academy course, sums up its answer this way: stay involved at every stage, first the structure, then each piece, then the whole thing. The writer remains accountable for what is sent.

The lesson's exercise lets him practice. He first chooses a reader. Then he starts a one-page memo about what will look most different about his work a year from now and how he will experiment his way there. He works through it with Claude in stages: the structure, then the thesis, then one paragraph at a time, giving feedback at each stage.